**Q: I set up a few SlickTrip alerts in Claude and have lost track of them. Do I have to delete one and start over to change the price?**

No, an existing alert can be edited. With the SlickTrip plugin from the Claude marketplace, you can ask at any time what you are tracking. From there you can change an alert's price bar, which is the price level set on that alert, or change its channel, meaning whether notices come by email or text. You can also stop an alert you no longer want. Separately, SlickTrip lets you share a trip as a link.